**`This forked session could not be started` in Claude Code**

```text
This forked session could not be started. Fork the conversation again to retry.
```

This notice shows up in a forked session's transcript. It means you forked a Remote Control session from claude.ai and Claude Code couldn't finish starting the background session that runs the fork on your machine. The session you forked from is unaffected and keeps running. Return to it, wait until it is idle, and fork it again.